`RESUME-LINK` is the log line with which the Claude Cookbook's scheduled repository reviewer, built on the Claude Agent SDK for Python, proves that a follow-up review continued the first one. It carries three proof fields. `same_session` is true when the two runs' session ids match. `prior_review_id_echoed` is true when the follow-up's `previous_review_id` equals the first review's id. `recalled_findings` counts how many of run 1's finding ids came back. The recorded run ended its line this way:

```
same_session=True prior_review_id_echoed=True recalled_findings=2/2
```